**Starting a Claude Managed Agents session with a mounted file (TypeScript)**

This how-to uploads a CSV, mounts it into a Claude Managed Agents session, and starts the agent without losing events. It uses the TypeScript SDK's `client.beta` namespace.

First, upload the file with `client.beta.files.upload()`. Next, list it under `resources` when creating the session. The `mount_path` says where the file is mounted, and it has to be absolute, so write `/data.csv` with the leading slash.

```ts
const uploaded = await client.beta.files.upload({ file })

const session = await client.beta.sessions.create({
  /* ... */
  resources: [{ type: 'file', file_id: uploaded.id, mount_path: '/data.csv' }],
})
```

Creating the session makes a session-scoped copy of the upload. As a result, `session.resources[0].file_id` holds a different value from `uploaded.id`. Keep both values if later code needs to tell the original from the mounted copy.

The third step is about order. A session reports its activity as events on an SSE stream, and the kickoff event is the first message that you send to set the agent working. Always open the stream before sending that event:

```ts
const stream = await client.beta.sessions.events.stream(session.id)
await client.beta.sessions.events.send(session.id, {
  events: [{ type: 'user.message', content: [{ type: 'text', text: 'Hello' }] }],
})
for await (const event of stream) { /* ... */ }
```

If the `send()` call came first, the agent could process the message and emit its earliest events while no consumer was attached, and your client would miss them. With `stream()` awaited first, the `for await` loop can start after the send and still read those events.